A developer building a lab-inventory assistant has a test copy of a self-hosted Claude Managed Agents server on a shared machine, reachable over plain HTTP at an internal hostname. He plans to sign in to it from his laptop with his company account.

That address won't do for terminal login, the sign-in through the organization's identity provider. The server URL passed to `cma-server-admin login` must be `https://`. Plain `http://` is accepted only for `localhost`, `127.0.0.1`, or `::1`. For the shared machine he needs an `https://` URL, and then he runs the command from the top of the extracted archive:

```bash
./cma-server-admin login https://cma.example.com
```

A server that he reaches at one of the three local addresses could stay on `http://`. To see which other flags the `login` command takes, he adds `-h` to it, and it lists them.